`agent` is passed to `client.beta.sessions.create` in Managed Agents (beta) in one of three shapes. As a bare ID string it selects the agent's latest version. As an object with `type: "agent"` it pins a specific `version`. With `type: "agent_with_overrides"` it replaces chosen fields for this session only, and `version` is optional there. The agent has to exist before the session is created.

```python
agent="agent_abc123"
agent={"type": "agent", "id": "agent_abc123", "version": 2}
agent={"type": "agent_with_overrides", "id": "agent_abc123", "system": "Reply briefly."}
```